The owner of a tutoring marketplace asks her developer a simple question: what do we pay for when Claude updates tutor profiles on partner websites? He had been looking for a fee per click.

The browser use tool (`browser_toolset_20260801`) follows standard tool use pricing, and it consumes tokens in two ways. The first is an overhead on each request for declaring the toolset, about 6,600 input tokens with the default members (the individual tools such as `navigate` and `screenshot`). The second is the content returned by the executor, meaning your code that carries out Claude's browser calls.

Returned content comes in two forms. Screenshot and zoom images are billed as image input. Text results add tokens too, including accessibility trees, page text, and console or network entries. His cost model needs one line for the overhead and another for what each profile update sends back.